`--check-integrations` is a flag accepted by the `cold-start-interview` skill of the `employment-legal` plugin in anthropics/claude-for-legal. When it is passed, the interview is skipped. The skill re-runs only the "What's connected?" check from Part 0 and then rewrites the `## Available integrations` table in the plugin's configuration file, `~/.claude/plugins/config/claude-for-legal/employment-legal/CLAUDE.md`.

```
/employment-legal:cold-start-interview --check-integrations
```